A team that wants Claude to follow the same rule in every thread of a Slack channel can state the rule once, in that channel. Sending `@Claude remember for this channel: keep replies short, and always include a link to the source.` is one example. From then on it covers threads started by anyone in the channel. Claude Tag, Claude in a Slack workspace, stores such standing instructions in what is called channel memory.